Elena writes desktop software for a music school and likes to chain calls into one line, going from a participant straight to displaying their camera. A teammate asks whether that chain is safe if one step hands back nothing.

The Zoom plugin's guide to the Zoom Video SDK for Windows, in Anthropic's knowledge-work-plugins repository, lists a rule for this: check for `nullptr` before use. The SDK is navigated by pointers, with each getter leading to the next object. The guide's example stores the result of `GetVideoCanvas()`, an `IZoomVideoSDKCanvas*` for SDK-rendered video, and subscribes only when that pointer is non-null:

```cpp
IZoomVideoSDKCanvas* canvas = user->GetVideoCanvas();
if (canvas) {
    canvas->subscribeWithView(hwnd, aspect, resolution);
}
```

Elena splits her chain the same way. The guide applies the same check to the share canvas returned by `pShareAction->getShareCanvas()`.